**Giving a model-driven Claude Code hook more time**

Sixty seconds is how long Claude Code waits by default for a hook's subagent to verify a condition, and the wait shrinks to 30 seconds when the event is `UserPromptSubmit`. That figure belongs to `agent` hooks, which are experimental. A single-call `prompt` hook is given 30 seconds. When a check such as a test run needs longer, the hook's definition can replace the default with a number of seconds, as in `"timeout": 120`. The field that does this is `timeout`, set on each hook individually.